**Q: I've been burned by bad numbers before. What does the Data Analyst plugin's `/analyze` check before it shows results?**

Anthropic's `/analyze` skill lists five validation checks for Claude to run before sharing results:

- **Row count sanity** asks whether the number of records makes sense.
- **Null check** looks for unexpected nulls that could skew results.
- **Magnitude check** asks whether the numbers are in a reasonable range.
- **Trend continuity** looks for unexpected gaps in time series.
- **Aggregation logic** confirms that subtotals sum to totals correctly.

Should any of the five raise concerns, the skill tells Claude to investigate and note caveats.